**I keep hearing "task budgets" around Claude Opus 5.6. Our coding agent runs on Claude Opus 4.5 with a thinking budget. Is this the thing that replaces it?**

No, those are two separate items in the Claude Opus 5.6 migration checklist for Messages API code. Claude Opus 5.6 rejects thinking budgets, and the replacement for them is an effort level.

Task budgets are a beta feature that the checklist suggests you try for agentic work. The suggestion covers migrations that start from Claude Opus 4.8, 4.7, 4.6, 4.5 or 4.1, so an agent on Claude Opus 4.5 fits. Swap the thinking budget for an effort level first, then try task budgets, keeping in mind their beta status.